Sharing customizations in Claude Enterprise (skills, plugins, and projects) brings both value and risk. A skill built by one member can codify a workflow the team already runs and spread it in a form that is more uniform and often faster and higher quality. Without governance, the result can be sprawl: tens of near-duplicate skills, untested workflows reaching teams that assume they were reviewed, or sensitive data made accessible by sharing a project organization-wide.